Noor builds a helper for a sailing club. Her script matches keywords such as "wind" to decide which weather lookup to run, and it breaks on questions that need two lookups in a row.

The Python client from the Model Context Protocol (MCP) "Build an MCP client" tutorial (Python MCP SDK 2.4.0 or higher) leaves that choice to the model, set to `claude-haiku-5-5`. For each query:

1. The client adds the query to the conversation.
2. It sends the conversation to Claude with the tool descriptions.
3. Claude decides which tools, if any, to use.
4. The client executes the calls through the MCP server.
5. Results go back to Claude.

Steps 3 to 5 repeat while Claude keeps asking for tools, up to `MAX_TOOL_TURNS` rounds, which is set to 10. The client then displays Claude's natural language response.